**`ANTHROPIC_AUTH_TOKEN`, `CLAUDE_CODE_OAUTH_TOKEN` and `apiKeyHelper` stop claude.ai plugin sync**

Each of these can supply Claude Code's credential: the first two are environment variables and the third is a script setting. When one of them provides the credential in place of your claude.ai sign-in, the plugins turned on for your claude.ai account neither sync nor load in that terminal session. This holds even if you signed in with `/login`. Terminal sync depends on being signed in with your claude.ai account.